**I've sized the first request of my Claude agent. What else do I need before I can estimate the cost of a whole run?**

You need the shape of the loop, the repeated cycle in which Claude calls tools and receives their results. Read the code and answer two questions. How many turns deep does the loop run? And do bulky tool results accumulate across those turns?

As an example, an agent that reads large files through a tool may keep each file's contents in the conversation as the run continues. The first request shows none of that buildup. Note both the turn depth and any accumulation in your Claude API cost profile, since spend is judged per completed task and a task spans the full loop.